# Decision guide: setting up a prompt eval for Claude

The Claude Academy course on Claude with Amazon Bedrock describes a typical prompt evaluation (eval) loop: draft a prompt, create an evaluation dataset of sample inputs, feed it through Claude, pass the responses through a grader that scores them, then change the prompt and repeat. Several choices inside that loop are left to you.

**Should I adopt a tool or build something simple?** Either can work. Eval workflows are assembled in many different ways, and both open source and paid tools are available. If you understand the five steps, you can start with a simple implementation and add more sophisticated evaluation criteria gradually as your needs grow.

**Who writes the dataset?** You can assemble the records by hand, or you can generate them using Claude.

**How many records do I need?** The course demonstrates the loop with three questions. Real-world evaluations might contain tens, hundreds or even thousands of records.

**What scale should the grader use?** The typical scale runs from 1 to 10. At the top, 10 is a perfect answer that leaves no room for improvement. A score of 4 signals definite room for improvement, and 1 is reserved for a poor or incorrect response.

**When do I stop iterating?** Each prompt version ends up with an objective score, so versions can be compared across iterations. At any point you can take the best-performing version and use it, or keep revising the prompt and rerunning the loop in search of a better approach.